Oluwaseun's agent calls a document search tool on an external MCP (Model Context Protocol) server. The server answers with links to files, and he wants those links as structured data in Python. His code looks for them and finds nothing.

The Python Agent SDK exposes them on `UserMessage.tool_use_result`, the dict of tool result data. When an external MCP tool's result contains `resource_link` blocks, the dict has a `resourceLinks` key. Its value is a list of dicts with the same keys as the TypeScript `SDKMcpResourceLink` type.

```python
links = (message.tool_use_result or {}).get("resourceLinks", [])
```

Here `message` is a `UserMessage`. Versions are the first thing for Oluwaseun to check: the key requires Python Agent SDK 0.2.150 or later and Claude Code v2.1.257 or later. The CLI bundled with that SDK version already meets the Claude Code requirement. The key is omitted for results with no links and for results from subagents.